Flag, archive, inbox and trash each give their name to a tool that an AI assistant can call when working with the macOS Drafts app: `drafts_flag`, `drafts_archive`, `drafts_inbox` and `drafts_trash`. All four come from Drafts, a Model Context Protocol (MCP) server in the Claude marketplace's plugins section that uses AppleScript to let assistants manage drafts, workspaces and tags and run actions.